`"omitted"` is the default value of `display`, a setting inside the `thinking` parameter, on Claude Sonnet 5.5. Under this value the API returns thinking blocks, the content blocks that hold Claude's reasoning in extended thinking, with empty text. Two things stay in place: each block still comes with its signature, and you are still billed for the thinking tokens. A request such as `thinking={"type": "adaptive"}`, which names no `display` value, gets this behavior. Setting `"display": "summarized"` returns a summary of the thinking instead.